The completion badge for AI Fluency for pK–12 Educators on Claude Academy is awarded for passing the course's final quiz, which requires 80% or higher. After a pass, the badge is added to the learner's account. From that account the learner can view the badge and share a verifiable link to it.